**Q: I left a long task running in a Claude Desktop SSH remote session, closed my laptop, and it died with an authentication error. What happened?**

While Claude Desktop is disconnected, the Claude Code engine on the host can only use the credential it already has. The turn keeps sending model requests until your provider or gateway refuses that credential, and at that point it fails with an authentication error. For a turn that might run longer than the credential lasts, keep the device awake and connected. Claude Desktop can then renew an expired credential when the provider or gateway responds with HTTP 401, or, on Amazon Bedrock, with its expired-token 403. Renewal also has requirements that depend on how you sign in.